The `k12-lesson-plan-creation` skill from Anthropic requires the learning targets in a science plan to state three dimensions explicitly and separately, with the framework names spelled out. Each has its own template:

- Science and Engineering Practice: "Students will [practice verb] to [purpose]"
- Disciplinary Core Idea: "Students will understand that [specific content idea]"
- Crosscutting Concept: "Students will apply [named concept] to [specific use]"

The skill forbids merging the dimensions into a single vague objective.